**If the arguments parse, the call must be complete, surely?**

*I've always used "did it parse?" as my test for finished tool calls. Now on the Claude API with `eager_input_streaming`, which streams tool input unbuffered.*

That test no longer holds. A response can stop in the middle of a `tool_use` block, for example at `max_tokens`, and the truncated input usually still parses as a valid partial object. A half-written file body looks like an ordinary string. The reliable signal is the response's `stop_reason`, which records why generation ended:

```python
if message.stop_reason == "tool_use":
    ...  # validate the input, then run the tool
```

`tool_use` is the only value on which tools should run. Every other stop reason, including `pause_turn` and `refusal`, can cut the input off, so run nothing in those cases.